**Can Claude Code write our ZDR eligibility check? I figured I'd paste in our customer list and let it build the matching from that.**

Claude Code can write the code, but leave the data out: don't paste end-customer names or Anthropic's eligibility list into Claude Code. To generate the check that tells you which of your platform's own customers are eligible for zero data retention (ZDR) on Claude Platform, update first:

```text
claude update
```

Then run this prompt in the repository that builds your requests:

```text
/claude-api customer-zdr-eligibility
```

The prompt doesn't work through a cloud platform or a Claude apps gateway, or with telemetry off. Matching customers against the list happens on your own systems.